`metadata` is an optional map of string keys to string values on a Managed Agents memory store in the Claude API beta on Amazon Bedrock. The pairs are for your own use. A store accepts at most 16 of them, each key can be up to 64 characters, and each value can be up to 512 characters.

```json
{
  "name": "User Preferences",
  "metadata": {
    "project": "onboarding"
  }
}
```